A head of marketing at an industrial equipment maker must report how much revenue her team deserves credit for. Some deals began with her campaigns. Others were opened by salespeople, though the buyers later attended her webinars.

The `performance-report` skill, found in the marketing plugin of Anthropic's knowledge-work-plugins repository, keeps these apart as two metrics. Marketing-sourced revenue is revenue from marketing-originated deals, and it shows direct marketing contribution. Marketing-influenced revenue is revenue from deals that marketing touched, and it shows broader marketing impact.

A deal that started with one of her campaigns counts as marketing-sourced. A deal that a salesperson opened, where marketing was involved along the way, counts as marketing-influenced but was not marketing-originated. Reporting the two figures under their own names lets leadership see the direct contribution separately from the wider effect.